A three-person team making a warehouse label tool has three operating systems: one Mac, one Linux laptop and one Windows PC. They want a single setup line in their team wiki for Anthropic's command-line tool, `ant`, so that everyone can sign in to the Claude API the same way.

One install script serves macOS, Linux, and Windows Subsystem for Linux (WSL):

```bash
curl -fsSL https://platform.claude.com/install/ant.sh | sh
```

The Mac and Linux developers run it in their terminals. The Windows developer can install the CLI by running that same command inside WSL.

The wiki needs one warning for him. If he signs in with `ant auth login` inside WSL, he must also run his code inside WSL so that it finds the sign-in. Launching the label tool from the Windows side would miss those credentials.